**Q: Aren't Skills just tools under a new name? I already define tools in my Claude API calls.**

No, the two address separate problems. Tools are about what Claude can do, and Skills are about how you want it done.

A tool connects Claude to data or to an action. With requests like "look up this code section" or "send this email," Claude calls the tool and something else runs to carry out the work.

A Skill is a folder with a `SKILL.md` instruction file that teaches Claude a procedure to follow, such as producing a report from your template. If your app needs Claude to reach information or trigger an action, give it a tool. If it needs Claude to work your way, attach a Skill.